A user who wants a filtered link to the Accounting, Roll Forward, Pivot Tables, Cost Basis or Trial Balances tab of the TRES Finance ledger will not get one from the link-building skill in the TRES Finance plugin for Claude Code. Claude is instructed to halt on such a request and tell the user that these tabs are not covered. Only the Transactions tab is supported by that skill, which is named tres-ledger-link.